**How linked billing usage is charged to a customer**

Linked billing, Anthropic's beta feature for billing a platform's customers directly, charges linked usage to the customer's prepaid balance or to its invoice. Not every credit on the customer's Claude Console account qualifies: some promotional credits can't be used for linked usage. The list of eligible credits isn't fixed, and Anthropic may update it as its credit programs change.